**Sorting my changes: files I created versus files I edited**

*Question:* Looking at our old Compose directory for self-hosted Claude Managed Agents, I see two kinds of local changes: files we wrote ourselves, and shipped files we modified. Same treatment for both when upgrading?

*Answer:* They are handled differently. Files you added to the old Compose directory get copied to the new release's Compose directory, and in your own Compose files you should check that relative paths still work from there. Shipped files that you modified are not copied, because the old version would discard the new release's changes. Repeat those edits by hand in the new files. The settings files `.env` and `compose.config.yaml` are separate from this rule, since the extraction step already copies them across.